**Q: A colleague told me that Claude Opus 5.6 got better with visual material too, not only long coding jobs. Is that right?**

Your colleague is right, going by Anthropic's own description. In the changelog entry that announced the model, Anthropic says that Claude Opus 5.6 is also better at understanding charts, diagrams, and 3D designs. Those are the three kinds of material it names. The claim comes alongside another about Opus 5.6, that it can work for hours with little steering on complex jobs like auditing a large codebase. Anthropic states the improvement on charts, diagrams, and 3D designs for Opus 5.6, in an announcement that also introduced Claude Sonnet 5.6.